**Test connection came back green. Is that enough proof that Inference hooks will stop the uploads we deny?**

No. That test sends only a prompt and no file frame, so file checks (beta) in Claude Enterprise's Inference hooks need a live trial. Once you're enforcing, wait about a minute. Then open a chat on claude.ai, upload one file that your rules deny, and watch for the refusal. Confirm that your AI security server's records also show the deny. Avoid plain text and code files for this, since they might get no file check at all.

Should the upload succeed, go through **Recent errors**, your rules, **Enforce verdicts**, **Mode**, **Requests inspected (%)**, and **Who is inspected**.